The value `tcrt_01JmWq4ZxnBvR7tKpY2sLdH9`, with its `tcrt_` prefix, is a sample certificate `id`, while `tnl_01Hx9Kp2RtQvMn3sWbYdLcF8`, prefixed `tnl_`, is a sample `tunnel_id`. Both appear next to `"type": "tunnel_certificate"` in the example response for retrieving a certificate registered on an MCP tunnel. That response belongs to Get Tunnel Certificate in the Claude Admin API, which is deprecated, superseded by `/v1/tunnels` on the Claude API, and due for removal after a migration window.